A system that an advisor brings up partway through data gathering cannot simply be merged into an alternatives brief; the book-of-record question, about which system to rely on, has to be put again first. Should two systems end up being pulled anyway and show one household at values apart by orders of magnitude, the brief states the conflict and leaves the outlier's numbers out of all tables and totals, without citing them as evidence. That second rule is the Magnitude-Conflict Convention, followed by the alts-brief skill in Anthropic's Claude for Financial Advisors plugin.